**Q: As I understand it, the big scan of email and chat during `/start` in Anthropic's productivity plugin is something I can decline. Is that so, and what does it read?**

A: Yes, it is optional. After decoding the task list, the `start` skill has Claude offer a comprehensive scan, explaining that it takes longer but builds much richer context about people, projects and terms. You can stick with what was already learned and add context later. If you accept, Claude is told to gather data from the MCP sources that are available:

- **Chat:** recent messages, channels and DMs
- **Email:** sent messages and recipients
- **Documents:** recent docs and collaborators
- **Calendar:** meetings and attendees

The skill's notes say to skip a source that isn't available and note the gap.